**Q: My instinct is to just start pasting my work into Claude and figure things out as I go. What does the AI Fluency for Scientists course say to do first?**

It says to plan before you hand anything over. In Claude Academy's AI Fluency for Scientists (beta), the part called "Lay the groundwork" advises scientists to do two things before giving an AI their work: develop a plan for how they will collaborate with it, and decide what data they feel comfortable sharing with it. By the end of that part, you should understand different approaches for collaborating with AI and have your own rules for what you want to share.